A newspaper reporter drew black boxes over several names in a PDF using Preview, and she plans to pass the file to an editor. The page looks clean on screen, but she wonders whether the hidden words could still be pulled out.

The Omitly plugin for Claude includes omitly-redaction for this doubt. According to its listing, omitly-redaction checks a local PDF for sensitive content that is still exposed or recoverable before the file leaves the machine. It also re-checks PDFs that were already "redacted", and the listing names black boxes, black bars and files redacted in Preview or Acrobat as examples. Her boxed-out file matches that description.

She adds Omitly to Claude from claude.com/marketplace/plugins/omitly and has the PDF checked while it is still on her computer, before sending it. The listing says that the tools are free and on-device, and that PDFs never leave the user's machine.